Late activities are Security posture activities that become queryable in Anthropic's Compliance API Activity Feed after the feed's usual 1-minute indexing lag, carrying a `created_at` that is already in the past. Any Security posture activity can be late. An integration that only moves forward, whether from a cursor or from an advancing `created_at.gte`, never sees one. The remedy is to re-read a fixed 4-hour look-back window on each run and drop the activities already stored.